**Q: I'm new to this. Apart from labels, tracking and claims, are there any EasyPost plugin tools for carriers, account details or reports?**

Yes. The tool list for the EasyPost plugin in the Claude marketplace also includes six entries beyond shipments, pickups, addresses, tracking, insurance, claims and refunds. Two have carriers in their names: `carrier_metadata` and `list_carrier_accounts`. Two more are list tools, `list_payment_methods` and `list_luma_rulesets`. The remaining two are create tools, `create_report` and `create_scan_form`. The plugin works with the EasyPost account that you connect, and its listing says you can ask Claude to confirm live carriers and can see how your account is set up without leaving the conversation.